**Q: Does a new hire still have to shadow senior people for weeks before the Brand Voice plugin for Claude is any use to them?**

Not according to the plugin's listing in the Claude marketplace, which names new hire onboarding as a use case. It describes a new sales or marketing hire who needs to start producing content immediately. Instead of shadowing senior teammates for weeks to absorb the brand voice, that person uses Brand Voice to generate on-brand content from day one. The listing's explanation is that "Claude already knows how the company sounds."